**Q: Is there a schema that's guaranteed impossible to satisfy? I need a deliberate `schema_enforcement_failed` for an integration test against the Claude API.**

Use this raw JSON schema with a short prompt:

```json
{
  "type": "object",
  "properties": {
    "next": { "$ref": "#" }
  },
  "required": ["next"],
  "additionalProperties": false
}
```

Every object is required to contain another object, so no JSON can ever match. Send it to a model that returns this stop reason, which applies to models later than Claude 5.5.

Set `max_tokens` to at least 1,024 (`maxTokens` in Java and PHP, `MaxTokens` in C# and Go), or the request can stop at the token limit first. Structured outputs don't support recursive schemas. The API accepts this one, but keep it for this test only.